A bicycle repair franchise is building a generator for long mechanic training manuals. The developer has started writing an event handler in Python that tracks each streamed block and decides which ones finished, and it is growing complicated.

Because the project already uses the Python SDK, that handler can go. For Resumable Messages, the Claude API beta that lets a long turn pause and continue, an SDK client reads the final message of the stream instead of assembling it from events:

```python
with client.beta.messages.stream(
    model="claude-opus-5-6",
    max_tokens=32768,
    messages=[{"role": "user", "content": "Write a full manual on wheel building."}],
    resumption={"type": "enabled"},
    betas=["resumption-2026-10-08"],
) as stream:
    response = stream.get_final_message()

print(response.stop_details)
```

The returned `response` has the same fields as a response without streaming. On a pause, the complete blocks are in `content` and the token is under `stop_details.resumption`.